Deriving a caller's tenant from a real credential, rather than from a fixed list of tokens, takes one substitution in the Claude Agent SDK hosting cookbook's Kubernetes tier: replacing the `authenticate()` stub found in `gateway/main.py` with the team's own identity provider (IdP). Until that change is made, the gateway relies on a static string of pairs written as `token:tenant,token:tenant`. The string is stored in the secret named `gateway-tenants`.